Marcus administers a Linux VM that hosts a self-hosted Claude Code runner. Years of other tooling left local agents listening on it, and he wonders whether a session could use one of them to reach the network or run commands.

Behind the self-hosted Agent Proxy (public beta), sessions run as the runner's user. No local service or Unix socket that this user can connect to may forward traffic or run actions on its behalf.

The example systemd unit for the runner hides host sockets under `/run` and `/tmp`. Marcus audits the rest of the VM in three steps:

1. He searches the other folders for socket files that the runner's user can write to.
2. He reads `/proc/net/unix` for listening sockets that have a name but no file.
3. He stops or moves any service found that forwards traffic or runs actions for the runner's user.